Without verification, an organization's shortlist on the Claude API can draw on four model families: Fable supplies three current models, Opus six, Sonnet four and Haiku two, for a total of 15. The full set of current models numbers 18. The missing three belong to a fifth family, Claude Mythos, and their aliases (the model IDs to use) are `claude-mythos-5`, `claude-mythos-5-1` and `claude-mythos-5-2`. They are Active, yet only verified organizations have access to them.